# Why PDF Parsing Was a Hard Problem at Wiz

Wiz is a cloud security platform with over 2,000 employees. It gives security teams visibility into their cloud environments, helps them manage security posture, and supports remediation across the full development lifecycle. One group inside the company, the Data Security Posture Management (DSPM) team, scans customer files in every environment and reads what they contain, looking for problems such as exposed credentials or sensitive data. Parsing PDF files is a critical task in that work.

The difficulty, as Anthropic's customer story on Wiz describes it, came from a language mismatch. All of Wiz's code is written in Go, a language known for memory safety and security properties, yet Go had no adequate library for parsing PDFs. The PDF specification is decades old and has hundreds of different implementations across applications and devices, which makes comprehensive parsing extremely complex.

Wiz's only reliable option was pypdf, a Python library. Running Python in a Go environment meant wrapping it in a resource-intensive sandbox, essentially a mini virtual machine, which hurt performance and could not run everywhere. Some environments used that sandboxed approach, while others depended on incomplete Go packages. The same file could therefore produce different results depending on which tool scanned it.

Liron Levin, a software engineer on the DSPM team, said he had wanted to fix the discrepancy for two years. Porting 50,000 lines of a 20-year-old Python library to Go by hand would, by his estimate, have taken two to three months of a highly specialized engineer's time. "No product manager would ever prioritize that," he said. The project sat on the backlog until Levin attempted the port with Claude Code, Anthropic's coding tool.